**Finished, still going, or nothing to wait for**

Three situations are possible when an async tool loop on the Claude Messages API replies to the `wait` tool, and Anthropic's Python example has a sentence for each. A background call has finished: "A result arrived." Work continues with nothing to report: "No news. The wait ended after {held_seconds} seconds.", where `time.monotonic()` supplies the elapsed time. Nothing is in progress: "No call is running." The reply needs no special block type and omits `status`. It is an ordinary `tool_result`:

```python
{"type": "tool_result", "tool_use_id": call.id, "content": wait_answer}
```